A mineral-survey company runs self-hosted Claude Managed Agents in three ways: a Docker Compose stack in the office, a Kubernetes cluster for production, and a few workers that an engineer launches by hand. Attached core-sample tables reach the agent's sandbox in the office but nowhere else.

The difference is expected. Copying files in and out of sandboxes, part of the Files API preview, depends on how sandboxes run:

- **Docker Compose:** copying starts as soon as the Files API is turned on.
- **Kubernetes:** copying needs its own step. Build the `cma-filesync` image, set `sandbox.files.enabled` to `true` in each environment's sandbox values file, and upgrade the sandbox chart. First build every sandbox image with the scripts and `ant` version in your release's archive, or new sandbox pods can't run any session. Only new sessions get copying.
- **Self-started workers:** these need another way to move data in and out.